A controller at a furniture maker is closing December and has to tell the CFO how far each revenue and expense line moved, in money and in relative terms. She uses the financial-statements skill from Anthropic's finance plugin (GitHub repository anthropics/knowledge-work-plugins), which tells Claude to run the same calculations on every income statement line item.

The dollar variance is the current period minus the prior period, or the current period minus budget. The percentage variance is (Current - Prior) / |Prior| x 100, with the absolute value of the prior figure as the denominator. Service revenue rising from $200K to $230K is therefore a $30K, 15% variance.

Margins and ratios are handled differently, with their change expressed in basis points, where 1 bp = 0.01%. A gross margin moving from 40.0% to 40.5% has risen 50 bp. The skill says qualified financial professionals should review statements before use in reporting or filings.